A caller who signs in to a self-hosted Claude Managed Agents server through an OpenID Connect issuer can match several group rules at once, and then gets the highest role among the matches. Three roles exist: `admin`, `developer` and `user`. Rules name a group literally or with wildcards, so `team-?` covers one character after the hyphen and `team-*` covers any run of characters. These rules are the `group` and `role` pairs in the `roles` list of the issuer's `auth.issuers` entry.